**The output schema isn't one of my messages, so I can tweak it between turns without losing prompt caching, right?**

No. On the Claude API, changing `output_config.format` invalidates any prompt cache for that conversation thread, even when the messages stay exactly as they were. That field holds the schema for JSON outputs, the structured outputs feature that sets the format of Claude's response.

Picture a support chat whose early turns use a schema with `name` and `email`. If a later turn sends a version that adds `plan_interest`, the format has changed and the thread's cache is invalidated. To keep the cache intact, decide on all the fields before the conversation begins and send an identical `output_config.format` on every turn.